**`agent.query` spans and the per-turn audit trail for Office agents**

Each `agent.query` span represents one user turn in Office agents telemetry sent to a custom OpenTelemetry collector. After a session in a direct provider deployment (Amazon Bedrock, Google Vertex AI, or a gateway) has been attributed to a user, order these spans by timestamp, just as in a Claude.ai deployment. Four attributes provide the audit trail: `user.message` (the prompt), `tool.input` (what was attempted), `tool.output` (the result), and `tool.accept_decision` (how the permission decision was made).